# Textbook passage: what switches server-side fallback on

A safety classifier sometimes refuses a request to Claude. Server-side fallback is the beta feature that has the API retry such a request on another model. It is offered on the Claude API and on Claude Models on Google Cloud (Anthropic managed). Three things must line up before a second model answers.

**A supported model.** Ten model IDs support the feature, in four families:

- Fable: `claude-fable-5`, `claude-fable-5-1`, `claude-fable-5-2`
- Mythos: `claude-mythos-5-1`, `claude-mythos-5-2`
- Opus: `claude-opus-5`, `claude-opus-5-5`, `claude-opus-5-6`
- Sonnet: `claude-sonnet-5-5`, `claude-sonnet-5-6`

**A recognized beta header.** Exactly two values work. `server-side-fallback-2026-07-01` permits either form of the field: the string `"default"` or a list of models. The older `server-side-fallback-2026-06-01` permits only a list and answers `"default"` with a 400 error. Under any other `server-side-fallback` beta, `fallbacks` itself produces a 400 error.

**The field on the request.** The header is permission, not activation. A call to `beta/messages/create` falls back only if that call contains `fallbacks`, so the choice is made one request at a time.

```json
{ "model": "claude-opus-5-6", "fallbacks": "default" }
```

The fragment shows only the two relevant fields. Even with them in place, the sole trigger is a refusal from a safety classifier. The protection also ends at the edge of the request: if one of your tools makes its own model call, `fallbacks` doesn't extend to it.

The two headers have a second role, because both are also fallback credit betas. When a request with `fallbacks` still ends in a refusal, that refusal has the token fields and can return a fallback credit token. The token can't be sent in a request that also carries `fallbacks`.